**Getting data instead of prose from `claude -p`**

When the next step in a pipeline is a script or a database, prose is awkward to consume. Claude Code's headless mode can return data in a shape you define. This example produces an array of exported function names:

```bash
claude -p "Extract the exported function names from src/core/style.js" \
  --output-format json \
  --json-schema '{"type":"object","properties":{"functions":{"type":"array","items":{"type":"string"}}},"required":["functions"]}' \
 | jq '.structured_output.functions'
```

The `jq` filter reads from `structured_output`, the response field that holds the schema-matching object. Two flags work together to produce it: `--output-format json` selects JSON output, and `--json-schema` supplies the schema that Claude's output must match.